The Admin API lets an organization's own systems set Claude Enterprise project tags (beta), the labels on claude.ai projects that reports group usage and cost by. It suits organizations with more projects than anyone could tag by hand in claude.ai, and those that keep their codes in another system that claude.ai should match. The tags themselves support charging spend back to cost centers, client-matter numbers or other codes, and they produce one total for a group of projects.